Only the `file://` scheme is allowed when a Model Context Protocol (MCP) client identifies roots, the directories or files that it returns for a `roots/list` request. The limit holds in protocol version 2026-07-28, which also deprecates roots, and other URI schemes may be allowed in later versions. The field bound by this rule is the `uri` of a `Root`.

```json
{
  "uri": "file:///home/user/repos/backend",
  "name": "Backend Repository"
}
```